Claude Models on Google Cloud (Anthropic managed) is the platform that the Anthropic Terraform provider manages when `platform` is `"google_cloud"`. The block also requires `google_cloud_project` and `workspace_id`. For the workspace you can use the Default Workspace, or another one made in the Claude Console or by an `anthropic_workspace` resource in a separate configuration.

```hcl
provider "anthropic" {
  platform             = "google_cloud"
  google_cloud_project = "my-project-id"
  workspace_id         = "wrkspc_01AbCdEf23GhIj"
}
```